**Adding to a list works, swapping a model doesn't**

Data engineer Elise added entries to her project's allow list in Claude Code and they took effect. She then changed her fallback model and tried to drop one of the company's deny rules, and neither change held.

Her company uses managed settings, the organization policy whose values take precedence over user and project settings, apart from a few security-sensitive exceptions. How they combine with her own settings depends on the key.

Array settings such as `permissions.allow` and `permissions.deny` merge: entries from lower-precedence settings join the managed ones. Elise can extend a managed list but cannot remove anything from it.

Three settings behave differently. For `fallbackModel`, `availableModels`, and `modelPicker`, the managed value replaces lower layers rather than merging. If her administrator set `fallbackModel`, Elise needs to ask them to change the managed value.